Among the content checks in the competitive-analysis skill's quality checklist, two concern the numbers in the deck. The skill, from the Market Researcher plugin in Anthropic's financial-services repository, tells Claude to confirm that "Every number has a citation" and that all metrics come from the same fiscal period. Where a metric comes from a different period, it must be flagged. Claude runs both checks before finishing the competitive analysis deck.